**`data_analyst_agent.ipynb` and the bot's analysis style**

`data_analyst_agent.ipynb` is the Claude Cookbook notebook that creates the Claude Managed Agents agent behind the Slack data analyst bot, and it contains the agent's system prompt. Swapping that prompt changes the bot's analysis style. Re-running the notebook creates a new agent and saves its ID to `.env`, from which the bot's Python setup code picks it up.

```python
load_dotenv(override=True)
ANALYST_AGENT = {
    "id": os.environ["ANALYST_AGENT_ID"],
    "version": int(os.environ["ANALYST_AGENT_VERSION"]),
}
```